**`git is not installed on this Mac. To install it, run xcode-select --install, then try again.`**

Claude Code can display this tool error on a Mac that has no git installation. The message carries its own fix in two steps. First, run the command that it names:

```bash
xcode-select --install
```

Then retry the action that produced the error. The wording is specific to Macs.